**Picking the right entry in the environment list**

A developer on a subtitle-timing service is about to start a session for a new blank agent that will run shell commands. The console of her self-hosted Claude Managed Agents server offers several environments, and she is tempted to take the first.

The choice matters. A blank agent's built-in tools, such as `bash`, run on a worker, so she should select an environment that a worker is polling. If she picks one with no worker, the first tool call waits until a worker runs it.

Administrators create environments, and they can see an environment's workers on its **Workers** tab in the console. If she isn't an administrator, she can ask one which environment has a worker, or ask for a new environment.